**Q: My Claude Code plugin is just a couple of slash commands. I assume I can skip making empty agents, skills and hooks folders? Also, does naming style matter?**

Your assumption is correct. The critical rules in Anthropic's plugin-structure skill treat components as optional and say to create directories only for the components that the plugin actually uses. A plugin with nothing but slash commands has a `commands/` directory and the required manifest at `.claude-plugin/plugin.json`, with no empty `agents/`, `skills/` or `hooks/` folders.

Naming style does matter. The same rules say to use kebab-case, meaning lowercase words joined by hyphens, for all directory and file names. The skill's own examples include the file `code-reviewer.md` and the directory `database-migrations/`.